# Decision guide: which Claude Code workflow fits the task?

Claude Code, Anthropic's coding agent, has distinct workflows for four common situations. Match your situation to a row.

| Your situation | What to use | What you get |
| --- | --- | --- |
| First time in a repository | `/init`, then ask for a tour | A guided walkthrough of the project structure |
| A pull request needs your judgment | `/pr [URL]`, then a question | A review, draft comments, a checked concern or a summary |
| A ticket is waiting for you | Two prompts against a connected issue tracker | A reviewable diff and the context to close the ticket |
| You keep retyping one multi-step prompt | A skill | A command that the team can reuse |

**New repository.** Run `/init` and then ask "give me a tour of this codebase — where's the entry point, how is it structured, what should I read first". The project context stays loaded until the session ends.

**Pull request.** With the GitHub CLI authenticated, load the PR through `/pr`. Claude Code can then summarize it, verify one specific concern, draft review comments or write a focused review.

**Assigned ticket.** This route works when the tracker is connected via MCP, an open standard, in `.mcp.json`. Ask "what's the top-priority issue assigned to me?" and follow with "go ahead and fix it". Claude Code queries the tracker, reads the ticket, finds the relevant code, proposes a fix and runs the tests.

**Recurring prompt.** A skill is a reusable multi-step prompt stored in a `SKILL.md` file. Choose it for work that repeats regularly and that teammates also do, such as release notes, PR descriptions, standup summaries or pre-commit checks.